The Anthropic account team is the party that turns on customer-managed encryption keys (CMEK) for an organization. Until that happens, the Claude Console shows no **Encryption keys** section, even with **Organization** selected in the dropdown menu at the top of the Data retention page. A role that doesn't include the section has the same visible effect, so CMEK being off is only one of two possible reasons.